Monthly credits for the Claude API come bundled with certain paid Claude subscriptions, even though Anthropic bills API usage separately from paid plans. The plans that carry these credits are Claude Max, Claude Ultra, and Claude Team. A subscriber on one of them who wants to use the API obtains API keys from the Claude Console, the developer platform that is set up separately from the chat subscription.